# Review: three draft routine messages for Claude Tag

A teammate drafted three messages to set up Claude Tag routines, which are jobs that Claude runs on a schedule from a Slack channel. Each draft is followed by review comments.

**Draft 1:** `@Claude check our tickets regularly`

A scheduled job needs the schedule and the work in the same message, and this one has no schedule and names no output format. A named format keeps recurring posts scannable. Model it on this message, and add a timezone after "9am" because schedules run in UTC:

```text
@Claude every weekday at 9am, read the open threads in this channel, check the tickets and pull requests linked in them, and post a one-line status per item. Skip anything with a ✅ reaction.
```

**Draft 2:** `@Claude tell us if anything interesting gets announced`

Neither the channels nor the topic is stated, and a watch stays useful only when both are. Suggested replacement:

```text
@Claude watch #product-announce, #eng-announce, and #design-announce. Once a day, post here if anything is relevant to user education. Skip days with nothing.
```

Matches are posted in the channel where you send this. To cover that channel too, wording such as "keep an eye on this channel and post a morning summary" works.

**Draft 3:** `@Claude every weekday at 9am Pacific, summarize open threads`

The schedule and timezone are right. What's missing is a request for actions, so the result would be only a recap. The phrase "waiting on someone" fixes that:

```text
@Claude every weekday at 9am Pacific, post a summary of open threads in this channel and anything that looks like it's waiting on someone.
```